**IDE autocomplete isn't helping me. Which package holds the Java types for tool-call approvals in Claude Managed Agents? I guessed the agents package.**

They are session event types, so look in `com.anthropic.models.beta.sessions.events`. The Anthropic Java SDK gives you two classes there, one for each half of the job:

```java
import com.anthropic.models.beta.sessions.events.BetaManagedAgentsAgentEvaluatedPermission;
import com.anthropic.models.beta.sessions.events.BetaManagedAgentsUserToolConfirmationEventParams;
```

`BetaManagedAgentsAgentEvaluatedPermission` is for detection. Its `ASK` value, found on a tool-use event's `evaluatedPermission()`, marks a call that has paused and is waiting for your decision.

`BetaManagedAgentsUserToolConfirmationEventParams` is for the reply. You build it with the paused call's ID and a result of `ALLOW` or `DENY`, then send it to the session. Sending also needs `EventSendParams`, which comes from the same package.